A graduate student named Tobias is writing a thesis on corporate strategy. His supervisor wants two layers of evidence: what analysts say about a sector, and what the companies themselves filed. Tobias wonders whether one data service inside his AI app can supply both.

According to its listing in Claude's marketplace, the Speeda connector covers both layers. On the analysis side, it gives access to analyst-written industry and trend reports and to expert insights. On the filing side, it gives access to primary disclosures such as securities reports and timely disclosures. It also provides standardized company financials. The listing adds that new data and features are added continuously, so what Tobias finds later in his project may go beyond what was there at the start. He can add the connector with the "Add to Claude" button at claude.com/marketplace/plugins/speeda.